**Ruby SDK loses the API key after a redirect**

*Our gateway redirects `http` to `https` on the same host. Since upgrading the Anthropic Ruby SDK, the redirected request arrives with no key. It's the same host, so why?*

The same host with a different scheme counts as another origin. Whenever the Anthropic Ruby SDK follows a redirect to another origin, it strips the `Authorization` header, and an `http` to `https` hop on one host falls under that rule.

What changed is where the key lives. The Ruby SDK for Claude API version `2026-10-21` carries the API key as `Authorization: Bearer <key>` rather than in `X-Api-Key`, so a cross-origin redirect now removes the key along with the header.